**Giving Claude enough to recover from a failed tool call**

A booking request through an MCP server can fail because the room ID is wrong, because the room is taken, or because the booking API is down, and each cause calls for a different response. If Claude reads only `Error executing tool book_room`, it has to guess among them. Naming the specific problem removes the guess, and adding an instruction points to the fix, for example `Rooms can't be booked at 2 a.m. Use a 24-hour clock, such as 14 for 2 p.m.` Every MCP tool error message should carry this pair: the cause and the next step.